**Q: New to this one. How do chats get their titles in the sidebar of the Chat SDK × Managed Agents quickstart?**

The first message of a fresh conversation doubles as its title. In this quickstart from anthropics/claude-quickstarts, that text travels from the browser as `useChat` message metadata. The bridge, meaning the server code between Vercel's Chat SDK and Claude Managed Agents, then writes it onto the session with `sessions.update()`.

Since the title lives on the Managed Agents session itself, and the sidebar is built from the sessions API, the sidebar and the Console agree on what the chat is about.